**Q: I'm brand new to federal contracting. Where's the main place to look, and how do I narrow it down?**

Start with SAM.gov. The grant-rfp-writer skill in Anthropic's Small Business plugin has a reference file, `opportunity_sources.md`, that describes SAM.gov as the central federal contract opportunity system. It lists five ways to search it: by NAICS (the code for the kind of work), set-aside type, agency, place of performance, and posting date. Of those, the file says the set-aside filters are the highest-value ones for a small business. A set-aside marks an opportunity as reserved for a category of bidder, as with a small-business set-aside, so that is the filter a small firm should pay most attention to.